A warehouse operations director has a scheduling agent that is useful only while the site is open, and he dislikes that it could be misused overnight. Anthropic's guide "Zero Trust for AI agents" points to attribute-based access control (ABAC) with context-aware policies, its permission model for the Enterprise tier, which most organizations with significant deployments should target. A permission model determines what actions an agent can perform. ABAC adds context to that decision by incorporating attributes of the request, including time, location, data sensitivity and risk score, and it adjusts permissions dynamically as the context changes. The guide's own example fits the director's concern: restrict an agent to operating hours so that it cannot be exploited outside of them. Here the time of the request becomes part of the authorization decision.